The Greenhouse MCP server, the official connector that links Claude with a Greenhouse recruiting workspace, handles jobs and job posts. As its Claude marketplace listing describes, Claude can create and update jobs, openings, hiring teams and job posts, with post locations included. Claude can also review the interview plan and the job boards for each job.